**Refusing an action without ending the delegated work**

Denying a permission in Claude Code does not have to halt the work handed to a subagent. The ability to keep going after a denial, and to look for another way to reach the goal, was reported as an improvement to subagents (the Task tool) in the Claude Code 2.1.0 release, dated January 7, 2026.